How an organization thinks, how its decisions get made and who owns what are things Claude comes to understand better the longer it works with a team, according to Anthropic. The company makes this claim about Claude Tag, its product in which team members bring Claude into Slack threads and channels by typing @Claude.